An operations manager at a logistics company keeps answering the same kind of question from new supervisors: how a damaged shipment gets handled here, or what happens after a carrier misses a pickup. She already uses Claude for drafting, and she wonders whether it could draw on the way her own company works when she asks it these things.

The Claude marketplace lists a plugin for this purpose, called Within, under the tagline "Explore your org's processes". Within brings an organization's processes and operational knowledge into an AI assistant such as Claude. It does so by connecting to the user's Within workspace, where the organization's processes can then be queried. To start, the manager opens the Within listing in the Claude marketplace and selects "Add to Claude".